A lawyer at a shipping company has found a dozen issues in a proposed deal. The chief financial officer doesn't want a flat list. He wants to know which issues are serious, which are likely, and which have to be raised to someone more senior.

The legal-risk-assessment skill in the Legal plugin for Claude is designed for that kind of sorting. It assesses and classifies legal risks using a severity-by-likelihood framework, which weighs how bad an issue would be against how probable it is. The framework comes with escalation criteria, which speak to the officer's third question.

The skill's stated uses include evaluating contract risk, assessing deal exposure and classifying issues by severity. The lawyer applies it to the deal and then reviews the classification, because the plugin's listing says that licensed attorneys should review all outputs.